**I'm new to this and have my key saved in an environment variable. Where does it go when I ask the Claude API for a Workspace member?**

Put it in the `Authorization` header, after the word `Bearer` and a space. This is called sending the key as a bearer token, and it is how Anthropic's example for the Claude API's Get Workspace Member endpoint authenticates. With the key stored in `ANTHROPIC_API_KEY`, the header is `Authorization: Bearer $ANTHROPIC_API_KEY`, and the whole request is:

```bash
curl https://api.anthropic.com/v1/organizations/workspaces/$WORKSPACE_ID/members/$USER_ID \
    -H 'anthropic-version: 2026-10-21' \
    -H "Authorization: Bearer $ANTHROPIC_API_KEY"
```

Keep the double quotes around that header so your shell substitutes the real key for the variable name.